# Refactoring in Python: six 404 branches become one

A worker reading generated files and artifacts from Anthropic's Compliance API had a branch for each 404 message it had seen:

```python
MESSAGES = {
    "generated metadata": ["Generated file not found"],
    "generated content": ["Generated file content not found", "File content not found"],
    "either generated": ["File not found", "Chat conversation not found"],
    "either artifact": ["Artifact version not found"],
}
```

The wording depends on the endpoint, the form of the ID and what is missing, but the remedy never changes: look up the originating chat with Get chat messages. The decision belongs to that lookup's result. In the rewrite, the caller passes in what it learned from the lookup and from the Activity Feed, the API's record of events.

```python
def after_404(lookup_status, deleted_at, named_in_claude_chat_deleted, still_listed):
    if deleted_at or named_in_claude_chat_deleted:
        return "remove from queue"
    if lookup_status == 404:
        return "diagnose chat"
    if not still_listed:
        return "possibly deleted on its own"
    return "ID confirmed"
```

The order matters, because the first matching step wins.

1. A populated `deleted_at`, or a `claude_chat_deleted` activity naming the chat, means the content behind the `claude_gen_file_...` or `claude_artifact_version_...` ID is gone.
2. A 404 on the lookup moves the question to the chat. Look for a recent `claude_chat_created` or `claude_chat_viewed` activity with that chat ID. If one exists and the read still fails, the chat was hard-deleted through the API or by retention-policy expiry, or it sits in an organization outside the key's scope.
3. For a chat that isn't deleted, `still_listed` comes from the `generated_files` and `artifacts` arrays on its messages. An unlisted file might have been deleted separately, which is a possibility and not a confirmation.